SDK-based context compaction, which the Claude Agent Python SDK configures with `compaction_control`, replaces an agent's history with a summary at a token threshold. The November 24, 2025 Claude Cookbook tutorial calls customer service ticket processing a perfect use case and gives four reasons. Each ticket workflow is largely independent. Completion summaries are needed, not full tool results. Natural compaction points exist after several tickets are completed. The workflow is also iterative and sequential. When the agent runs on Opus 4.6, server-side compaction is recommended instead.